Claude Ship is an Anthropic product for the work that follows opening a pull request (PR). Introduced in beta on November 23, 2026, it can review PRs, fix them, and decide what is ready to merge. Those merge decisions rest on policies that each team sets. Teams keep control over where Claude Ship runs and over which changes still need a person.